A climbing club's secretary, Tomás, has a bot connected through the Telegram plugin for Claude Code. It answers him in private chats, but after he added it to the club's group chat it stayed silent.

The group has to be listed under `groups` in `~/.claude/channels/telegram/access.json`. That key is an object naming the groups the bot is active in, and an empty object makes the bot DM-only, meaning it handles direct messages and nothing else. Each entry is keyed by the supergroup ID, a negative number with a `-100` prefix, and holds two settings: `requireMention` and `allowFrom`.

```jsonc
"groups": {
  "-1001654782309": {
    "requireMention": true,
    "allowFrom": []
  }
}
```

Telegram's interface does not show supergroup IDs. Tomás can run `/telegram:access` to see recent dropped-from groups, then opt the group in with `/telegram:access group add -1001654782309`, using his own group's ID.